A workspace ID on Claude Platform on AWS has the format `wrkspc_` followed by an alphanumeric identifier. You get one by creating a workspace, which the AWS Console prompts you to do after you complete the Anthropic organization setup. To look up the ID, open **Workspaces** on the Claude Platform on AWS service page in the AWS Console, or find it in the Claude Console.